Asking Claude Opus 5.5 for a large code scaffold in one response, with room for 300,000 tokens, takes three things in Python: `max_tokens=300_000` in the request parameters, the header `output-300k-2026-03-24` in the `betas` list, and types imported from the beta modules under `anthropic.types.beta`. This is extended output, a beta that works only on the Message Batches API, so the call to use is `client.beta.messages.batches.create`.

```python
import anthropic
from anthropic.types.beta.message_create_params import MessageCreateParamsNonStreaming
from anthropic.types.beta.messages.batch_create_params import Request

scaffold = Request(
    custom_id="long-form-request",
    params=MessageCreateParamsNonStreaming(
        model="claude-opus-5-5",
        max_tokens=300_000,
        messages=[
            {
                "role": "user",
                "content": "Generate a full project scaffold for a library catalog web service.",
            }
        ],
    ),
)

client = anthropic.Anthropic()
message_batch = client.beta.messages.batches.create(
    betas=["output-300k-2026-03-24"],
    requests=[scaffold],
)
print(message_batch)
```